**`fork_session()`, `delete_session()`, `task_budget` and `SystemPromptFile`**

`fork_session()` and `delete_session()` are session management functions that version 0.1.51 of the Claude Agent SDK for Python introduced, together with offset-based pagination for session listing. `task_budget` was added in that version as an option for token budget management. `SystemPromptFile`, also new in 0.1.51, provided support for the `--system-prompt-file` CLI flag.